A librarian who codes on the side has written a tool that searches the catalogue and changes nothing. She would like connecting clients to know that it only looks things up.

On an MCP server, the way to say so is the tool annotation `readOnlyHint`. Annotations are values that help clients understand how a tool behaves. According to the mcp-builder skill's best practices reference in the anthropics/skills repository, `readOnlyHint` is a boolean meaning "Tool does not modify its environment", and its default is false.

Because of that default, her search tool is not marked as read-only unless she sets `readOnlyHint` to true, so she sets it. One limit applies to this annotation as to every other: it is a hint and not a security guarantee, and clients should not make security-critical decisions based solely on it.